Pod readiness is the Helm test of a tunnel client's connection to Anthropic when a Claude Enterprise MCP tunnel request fails. Check that each pod is Ready, a state that takes at least one connection. Docker Compose installs use the `doctor` command instead, which is given in the troubleshooting case "The tunnel client never connects". Follow the case for whatever result `doctor` returns, including a pass. This is the first of three points of failure to check.